**`cache_control` in two places for a Claude conversation (Python)**

`cache_control` appears twice when a multi-turn Claude Messages API conversation uses explicit breakpoints, meaning markers on individual content blocks: once on the system prompt's text block, and once on the last block of the last user message. That message's `content` is written as a list of text blocks so the marker has a block to attach to. With the Anthropic Python SDK:

```python
client = anthropic.Anthropic()

response = client.messages.create(
    model="claude-opus-5-6",
    max_tokens=1024,
    system=[
        {"type": "text", "text": "...long system prompt", "cache_control": {"type": "ephemeral"}}
    ],
    messages=[
        {"role": "user", "content": [{"type": "text", "text": "Tell me about the solar system."}]},
        {"role": "assistant", "content": "It consists of eight planets..."},
        {
            "role": "user",
            "content": [
                {"type": "text", "text": "Good to know."},
                {"type": "text", "text": "Tell me more about Mars.", "cache_control": {"type": "ephemeral"}},
            ],
        },
    ],
)
```